**Anthropic-hosted MCP servers and description limits in Claude Code**

Some of the MCP (Model Context Protocol) servers that Anthropic hosts at `api.anthropic.com` are exempt from Claude Code's description truncation. Their tool descriptions and server instructions reach Claude in full. The environment variable `CLAUDE_CODE_MAX_MCP_DESCRIPTION_LENGTH`, which sets the character limit for MCP descriptions and instructions in a session (v2.1.280 or later), doesn't cut them either. The exemption covers some of the servers at that host, not every one of them.